**Which status shows while a tool call awaits confirmation?**

In Claude Managed Agents (beta), a pending tool confirmation is treated as waiting for input, the same as waiting for the user's next message. Both cases report `idle`. A brand-new session lands in that state too when `initial_events` was omitted at creation. During the periods when the agent is actively executing, the session reports a different value, `running`.